A graduate student's literature-review agent has run on plain text for weeks without trouble. She now plans to feed it figures from papers and wonders whether any size limit stands in the way.

One does. The Claude Agent SDK for Python has a message buffer whose ceiling is the `max_buffer_size` option of `ClaudeAgentOptions`, and its default is 1MB, which is 1,048,576 bytes. Images or large data can go past that amount, and a JSON message over the limit produces a buffer overflow error. Pictures are a particular risk because they are base64-encoded in messages, which makes them bigger than their files.

Before adding the figures, she raises the ceiling to the 10MB that the Claude Cookbook suggests for typical multimodal work:

```python
from claude_agent_sdk import ClaudeAgentOptions

options = ClaudeAgentOptions(
    model="claude-opus-5-5",
    allowed_tools=["WebSearch", "Read"],
    max_buffer_size=10 * 1024 * 1024,
)
```